A Claude Managed Agents event stream delivers only the events emitted after it attaches, so a client should open the stream before it sends a message. The assistant-ui quickstart in anthropics/claude-quickstarts follows this order. Its browser code opens `/api/sessions/[id]/stream` before posting, then keeps that one tail open across turns and across the pause while an approval waits. The file `session-controller.ts` enforces the sequence, and the quickstart's setup guide warns against moving the send in front of the attach.